**Worked example: create an agent with curl and inspect it with jq**

This request creates a Claude Managed Agents agent on `claude-opus-5-5` with the agent toolset. The endpoint is in beta, so the `anthropic-beta` header must contain `managed-agents-2026-04-01`.

```bash
curl https://api.anthropic.com/v1/agents \
    -H 'Content-Type: application/json' \
    -H 'anthropic-version: 2026-10-21' \
    -H 'anthropic-beta: managed-agents-2026-04-01' \
    -H "Authorization: Bearer $ANTHROPIC_API_KEY" \
    -d '{
          "model": {"id": "claude-opus-5-5"},
          "name": "My First Agent",
          "system": "You are a general-purpose agent.",
          "tools": [{"type": "agent_toolset_20260401"}]
        }' > agent.json
```

Start with the two bookkeeping fields:

```bash
jq '{version, updated_at}' agent.json
```

The `version` is the agent's current version as an int32. Counting begins at 1, and the number goes up when the agent is modified. The `updated_at` value is a timestamp in RFC 3339 format.

Next, look inside the toolset:

```bash
jq '.tools[] | select(.type == "agent_toolset_20260401")
    | {default_config, tools: [.configs[] | {name, enabled}]}' agent.json
```

The `default_config` object is the resolved default for agent tools, made of `enabled` and `permission_policy`. The names that can show up under `configs` are `write`, `glob`, `grep`, `web_fetch`, `web_search`, `bash`, `edit` and `read`.

Finally, pull the extra fields of the `web_search` entry, if one is listed:

```bash
jq '.tools[].configs[]? | select(.name == "web_search")
    | {allowed_domains, blocked_domains, user_location}' agent.json
```

All three are optional. The two domain fields are string arrays, and `user_location` is a `BetaManagedAgentsUserLocation` or null. Because jq prints null for an absent key, this output does not separate a missing `user_location` from a null one.